A KMS key that protects a customer-owned Amazon S3 bucket in Enterprise Frontier Safeguards (EFS, in beta) must not be disabled or scheduled for deletion while you keep the bucket. Either action makes writes and reads start to fail. If the key was disabled, enable it again. If its deletion was scheduled, cancel the deletion before the chosen waiting period of 7 to 30 days ends, then enable the key, because AWS leaves it disabled. After the waiting period, AWS KMS deletes the key and nobody can read what it encrypted.